**`user.tool_confirmation` in Claude Managed Agents**

`user.tool_confirmation` is the event that a client sends to answer a tool call awaiting confirmation in a Claude Managed Agents session. Such calls are identified by the `evaluated_permission` field on a tool-use event: when its value is `ask`, an answer is required. The client answers every such event, and does so when the tool-use event arrives on the session's event stream.